When a Zoom app's scopes have changed, users need to give consent again, and every required scope needs approval. A company-wide deployment also depends on the app being set up for the correct audience and the correct install flow. Confirming these points is among the common fixes recommended by "Enterprise App Deployment (Account-Wide Install / Approval)", the use-case guide in the Zoom plugin for Claude, published in the anthropics/knowledge-work-plugins repository.